Discard the response and try again a limited number of times: that is the handling for a schema mismatch on Claude Sonnet 5.6. Mismatches are uncommon, but they can occur with strict tool use as well as with structured outputs. How you detect one depends on the platform, since Amazon Bedrock returns an error. Otherwise, watch for a stop reason that models such as Claude Sonnet 5.5 or Claude Haiku 4.5 don't produce, named `schema_enforcement_failed`.